**Headline score under a train/test split**

The headline score is the number reported from hill-climbing a Claude-powered app, and under the default train/test split it comes from the test slice. Every round scores train and test alike. The difference is in reading: the analyzer, which studies transcripts to propose changes, opens train transcripts only and never test ones. The test score also determines which round is the winner.